# Worked example: Microsoft sign-in to Foundry from Claude for Microsoft 365

Priya administers an organization whose Connection page uses Microsoft Entra ID to sign in to Foundry. She wants members of the Claude add-in for Excel, PowerPoint, Word, and Outlook to connect without a Foundry API key. Microsoft sign-in does this where it is available: the add-in uses the work account signed in to Office and the Entra app on the Connection page, and it renews the token itself.

**Eligibility.** Her tenant is in Microsoft's commercial cloud, the only place this works. The Connection page names the resource, tenant ID, and client ID, as Foundry requires.

**Step 1: sideloading.** A sideloaded manifest can request tokens from an app with the redirect URI she is about to add. With the add-in deployed, she turns off Office Store access for Excel, PowerPoint, and Word and confirms that members still see the add-in. For Outlook she removes the My Custom Apps role. She notes that these settings may not block every sideloading method.

**Step 2: redirect URIs.** She adds a Single-page application platform with `brk-multihub://pivot.claude.ai`, knowing that another Claude organization a member authorizes can request the member's tokens from this app. The registration also lists `https://pivot.claude.ai/msal-redirect.html`, which Microsoft sign-in doesn't need. Neither a manifest's sign-in nor Bedrock's uses this app in Office on the web, so she removes it.

**Step 3: consent and access.** The app gets the Azure Cognitive Services delegated permission `user_impersonation`, and she grants admin consent. Members receive the Cognitive Services User role on the resource. Had she been configuring a gateway that takes an ID token, the app would have needed the Microsoft Graph delegated permissions `openid`, `profile`, `email`, and `User.Read`.